**The SDK parses my Java input class for me, so how would a Claude tool ever get hold of my database client?**

The input class only carries the arguments Claude sends. The work happens in the function you pair it with in `BetaRunnableTool.of`, and because that function is a lambda, it can use objects from your application. Create the object first, then reference it:

```java
WeatherService weatherService = new WeatherService();

BetaRunnableTool getWeather = BetaRunnableTool.of(
    GetWeather.class,
    input -> BetaToolResultBlockParam.Content.ofString(
        weatherService.currentWeather(input.location, input.unit)));
```

`WeatherService` stands in for something your app already has, and `GetWeather` is the input class with `location` and `unit` fields. Swap in your database client or an API wrapper and the pattern is identical. When Claude calls the tool, the beta tool runner passes the parsed input to the lambda.